A cached JSON schema with a limit of 24 hours since last use, unstored prompts, unstored outputs from Claude, and restrictions on Covered Models: these are the qualified Zero Data Retention (ZDR) terms for structured outputs, Claude Platform's feature for schema-following responses. They extend to one tool setting as well, since that setting uses the same grammar pipeline. The setting is `strict: true` on a tool, known as strict tool use.